**Why `value.text` is empty in a Claude Code `http.fetch` hook**

If a mod's `http.fetch` hook awaits `next(e)` on one of Claude Code's own requests, such as a model request, the resolved `value.text` has nothing in it. Claude Code consumes that response body itself, so the hook should look at `value.status` and `value.headers`. The marker for this state is `value.isStreaming` set to `true`; leaving that field off a returned `value` lets the hook supply its own `text`. These events exist from Claude Code v2.1.321, and under the built-in guard only mods counted as the organization's receive them.